**Reading the URL layout of Claude Managed Agents deployments before writing an HTTP client**

A developer who calls the Managed Agents beta without an SDK needs two path families for scheduled work. A *scheduled deployment* runs an agent on a recurring cron schedule, and every firing creates a session. A *deployment run* is the record left by one attempt to trigger a deployment.

The first family changes things, and every request in it is a `POST`. `POST /v1/deployments` (CreateDeployment) creates the deployment, whose ID begins with `depl_`. Posting to the deployment's own path is UpdateDeployment, which alters its configuration. Four sub-paths cover the remaining actions:

```
POST /v1/deployments
POST /v1/deployments/{deployment_id}
POST /v1/deployments/{deployment_id}/pause
POST /v1/deployments/{deployment_id}/unpause
POST /v1/deployments/{deployment_id}/archive
POST /v1/deployments/{deployment_id}/run
```

The `/run` sub-path (RunDeployment) triggers the deployment immediately, without waiting for the cron schedule. Such a run has `trigger_context.type: "manual"`.

The second family reads history, and it sits at its own top-level path:

```
GET /v1/deployment_runs?deployment_id=...
GET /v1/deployment_runs/{deployment_run_id}
```

A client therefore passes a `depl_` ID in two different positions. It goes in the path when acting on the deployment and in the `deployment_id` query parameter when listing runs with ListDeploymentRuns. GetDeploymentRun takes the run's own ID in the path.

Each of these requests needs an `anthropic-version` header (for example `2026-10-21`), an API key in `x-api-key` or as `Authorization: Bearer <key>`, and the beta header `anthropic-beta: managed-agents-2026-04-01`.